SEP-2260, a Model Context Protocol (MCP) proposal created 2026-02-16, gave future transport implementations a guarantee to build on: sampling and elicitation requests from a server occur only within the scope of a request that the client initiated. As a result, a transport does not need to support arbitrary server-initiated request/response flows on standalone channels. Request correlation and lifecycle management are simplified as well.